A travel company's itinerary planner calls Claude Sonnet 5.5 on Amazon Bedrock (bedrock-runtime), and all its code uses Converse. Detailed month-long itineraries stop before the final week, and the developer wants Claude to finish them in a follow-up request.

Resumable Messages do this. The beta feature pauses a long assistant turn and hands back a resumption token, which a later request uses to continue from the stopping point. Claude Sonnet 5.5 is a supported model on Amazon Bedrock (bedrock-runtime), so the model can stay.

The call path has to change, however. On bedrock-runtime, Resumable Messages work only through InvokeModel, and Converse does not offer them. The developer therefore moves the itinerary requests to InvokeModel and enables the feature with the `resumption-2026-10-08` beta header. The feature is also unavailable in AWS GovCloud.